**Q: Can I treat `/v1/organizations/rate_limits` as the full inventory of every limit on my Anthropic organization? I'm building a capacity dashboard.**

It covers less than that. This Rate Limits API endpoint, part of the Claude Platform Admin API, returns the limits applied at the organization level for the Messages API and its supporting resources. In practice you'll see groups of models, plus groups for the Message Batches API and the web search tool. Limits for other products aren't included, and Claude Managed Agents is one example of a product that's left out. Label the dashboard panel accordingly, so that nobody reads a missing Managed Agents row as a fault in your data pull.